The rollout plan at a chain of climbing gyms assigns one line to the helpdesk lead: hook the new prompt filter up to Claude on Friday. The developer who wrote the plan assumed that the lead's **Admin** role in claude.ai was enough.

That line needs a different assignee. Connecting such a filter means configuring Inference hooks, the feature that holds prompts and tool calls until the organization's own AI security server returns an allow or deny verdict. Configuration requires the `organization:manage` permission. Only the **Owner** and **Primary owner** roles hold that permission, and **Admin** doesn't. The developer should book time with someone in one of those two roles and hand over the server's `https://` URL. The plan also depends on the gym chain being a Claude Enterprise organization, because Inference hooks are unavailable to any other kind.